To put the same question to every contract in a buy-side review, each column of a review table needs an identifier, a heading, a kind of answer and the question itself. In the claude-for-legal tabular-review skill from Anthropic, these are the YAML fields `id`, `label`, `type` and `prompt`, and a column of type `classify` adds `options` for its fixed set of answers:

```yaml
    - id: auto_renewal
      label: "Auto-Renewal"
      type: classify
      options: [none, annual, fixed_period, evergreen]
      prompt: "Does the agreement auto-renew? On what cycle?"
```

Entries like this one sit in the `columns` list under `schema:`, next to a `name`, which here is "M&A Diligence — Standard".